Copying settings word for word from the Claude Console's CloudFormation template isn't quite enough when you create an Amazon S3 bucket, its KMS key, and IAM roles with your own tooling for Enterprise Frontier Safeguards (beta) customer-owned storage. Some values in the template are stand-ins that you fill in for your own setup. They appear as `${…}` placeholders, and your own values go in their place. One of them has a set answer: the partition is `aws`.